The Zoom plugin's guide "Backend Automation with Server-to-Server OAuth" includes two tests for its token function, `getZoomToken()`. The first checks that the access token matches a pattern of three dot-separated segments. The second calls the function and checks that Redis then holds a value under `zoom_s2s_token`.

```javascript
describe('S2S OAuth', () => {
  it('should get valid access token', async () => {
    const token = await getZoomToken();
    expect(token).toMatch(/^[A-Za-z0-9_-]+\.[A-Za-z0-9_-]+\.[A-Za-z0-9_-]+$/);
  });
  
  it('should cache token in Redis', async () => {
    await getZoomToken();
    const cached = await client.get('zoom_s2s_token');
    expect(cached).toBeTruthy();
  });
});
```